When preferences change, most evaluation systems have to be rebuilt, because their criteria were fixed at the start. That is how Metaview characterizes the common pattern. The company said it took a different route for reviewing job applications: it built a system that treats each decision a recruiter makes as something to learn from, so that the system evolves along with the recruiters. This work is the topic of Metaview's Code with Claude session, titled "How Metaview built self-improving prompts for application review."